**Q: I've written several skills that run straight through a list of steps. My next one has to do different things depending on the situation. Am I right that Anthropic's skill-creator guidance has a separate pattern for that?**

Yes. The workflow patterns reference (`workflows.md`) of the skill-creator skill, part of the financial-analysis plugin in Anthropic's anthropics/financial-services repository, calls it a conditional workflow. Its advice reads: "For tasks with branching logic, guide Claude through decision points." A decision point is a step where the skill poses a question and names the path to follow for each answer.

Your earlier skills match the reference's other pattern, the sequential workflow, which breaks a complex task into clear, ordered steps. The conditional workflow is the pattern it recommends when the task branches.